When Claude's work in a Slack thread pushes Claude Tag usage past 75% or 90% of the spend limit, the warning isn't confined to that thread. Claude puts it at the channel's top level, in whichever channel it was working at that moment, so the whole channel can read it. One-to-one DM usage is the exception and produces no such message. The warning is known as the spend limit heads-up.